**Documentation that came out of debugging a broken Zoom sample**

Debugging a Zoom SDK sample that did not work produced, by its own account, the document set of a Windows skill in the partner-built Zoom plugin, published in Anthropic's knowledge-work-plugins repository on GitHub. A developer who wants the why and how opens Concepts, one who needs complete working code opens Examples, one solving a problem opens Troubleshooting, and one looking up information opens References. The skill with these four document types is named zoom-meeting-sdk-windows.